**Q: Once the build-connector skill in Anthropic's Small Business plugin finds a vendor's API, what details does it have Claude dig out?**

The discovery file focuses on auth, endpoints and limits, and skips SDK docs, tutorials and marketing pages. For the auth method, OAuth and tokens are fine, while password-only is a problem worth flagging. Rate limits determine whether a daily pull is viable. Only the specific endpoints the scope needs matter, not the whole API. Write support determines what is possible and what gates are needed. The changelog shows how often the API breaks, as context on reliability, even though nothing gets built against it. The file stresses checking early whether the owner's plan includes API access, which is frequently gated to higher tiers.